**Our office switches ISPs next week. Can I replace the old range with the new one in a single IP allowlist update on the day?**

Don't; keep both ranges on your Claude organization's list until the move is finished. With the Admin API's IP allowlist endpoints (beta), the sequence is:

1. Add the new range while keeping the old one.
2. Wait about 15 minutes, then confirm that the apps and traffic you're moving work from the new range.
3. Move the traffic.
4. Remove the old range, sending that request from an address that stays listed.

For step 2, test the real apps. The allowlist endpoints follow a change within seconds, so a successful call to them doesn't prove that the change has reached your traffic.